Port 6274 was already taken on Mei's laptop, so she started the MCP Inspector container with `-p 127.0.0.1:8080:6274`. Now every attempt to connect to a Model Context Protocol server from her browser fails with `403`.

The cause is the origin, which is the scheme, host and port that the browser reports. After the remap it is `http://localhost:8080`, which no longer matches the in-container port. Either of two fixes works. She can move the Inspector's own port so that both sides agree:

```bash
docker run --rm -e CLIENT_PORT=8080 -p 127.0.0.1:8080:8080 \
  ghcr.io/modelcontextprotocol/inspector
```

Alternatively, she can keep the remap and allow the new origins:

```bash
docker run --rm -p 127.0.0.1:8080:6274 \
  -e ALLOWED_ORIGINS=http://localhost:8080,http://127.0.0.1:8080 \
  ghcr.io/modelcontextprotocol/inspector
```

In both commands the `127.0.0.1:` prefix stays, because a bare port mapping publishes on every host interface.